Pruning on a model with preserved thinking has a side effect in a Claude API computer use loop: removing a screenshot invalidates every later thinking block already in the history. A request that still includes those blocks can get a 400 error. On-demand compaction (in beta) is the preferred route on these models. When compaction can't be used, prune several screenshots at a time and drop the invalid blocks. Claude then continues without that reasoning, which can cost more output tokens.